**Surely the biggest model has the broadest thinking-budget coverage?**

*I'd expect an Opus model to support `budget_tokens` in the most places. Am I wrong?*

You are: Claude Haiku 4.5 has the widest reach. Extended thinking (`thinking.type: "enabled"` with `budget_tokens`, a legacy Messages API feature) is available for it on every listed platform: the Claude API, both Amazon Bedrock variants, Claude Platform on AWS, both Claude Models on Google Cloud offerings and both Microsoft Foundry hosting options. On Amazon Bedrock (not bedrock-runtime) and Foundry hosted on Azure it is the sole model listed. Claude Opus 4.5 is missing from those two, and Claude Opus 4.6 is missing from them as well and is deprecated wherever it does appear.